A reader of this first-pass patent memo moves from what was examined to what must still be checked. Subject and Search scope come first, then Patents identified and Claim charts — first pass. Open questions and Signals (not confirmed patents) follow. The last three sections are Recommended next steps, Willfulness note and Citation verification. That nine-section layout is the output template of `fto-triage`, the freedom-to-operate triage skill in the ip-legal plugin of Anthropic's claude-for-legal repository.